# Decision guide: using a hosted browser service with the Claude SDK browser toolset

The browser toolset in the Claude Python and TypeScript SDKs (beta) lets Claude operate a browser through a driver, the code that performs each call. Before you point a driver at a hosted browser service, work through these questions.

**Does the browser count as remote?** It does. A remote browser is any browser that shares no filesystem with the process running the SDK. Hosted services qualify, as do a browser in another container and one reached at a DevTools URL.

**Which checks stay with you?** The URL policy, request interception, and the `confirm` approval callable all keep running in your process.

**Which controls move to the provider?** Egress and host isolation move. Your own egress policy has no effect on the hosted browser, so the driver's request hook is the only check you have on its requests. Find out what the browser's network can reach.

**Does the task need uploads?** Leave `file_upload` off unless the driver checks upload paths where the browser runs, using a `BetaFilePolicy` of its own. A `BetaFilePolicy` vets the paths and document IDs of each upload and decides whether Claude sees a download's path. The SDK can't tell that a browser is remote, so this choice falls to you.

**Does it need downloads?** Have the browser refuse them unless its own host has the confined download setup.

**What secrets and copies exist?** The provider's API key and the session's connection URL, which can contain a key, must stay out of logs, tool results, and error text. If the provider records sessions, each recording duplicates everything Claude saw and typed, and the provider's retention terms govern it.